**The Okta Native application for Claude Desktop gateway single sign-on**

A **Native** application in the Okta Admin Console is the registration that lets Claude Desktop users sign in to an organization's LLM gateway with their Okta work accounts. Create it with two grant types: **Authorization Code** and **Refresh Token**. Choose a fixed local port, such as `53180`, and register this redirect URI:

```text
http://127.0.0.1:53180/callback
```

The port has to be fixed because Okta matches redirect URIs exactly, port included. If you add a second redirect URI for developers who sign in from Claude Code in the terminal, that URI takes the same port.